Claude Sonnet 4.5, one of two models with context awareness, has a retirement status that matters to anyone planning around that capability. The model is retired on Anthropic-operated platforms, while partner-operated platforms follow retirement schedules they set themselves. Context awareness is the tracking of remaining context window throughout a conversation, and Claude Haiku 4.5 is the only other model that has it.